Scheduling a film shoot takes a production assistant all afternoon, one message at a time, with an agent on Claude Managed Agents. Each message reaches the developer's server as a fresh web request, so the afternoon's work is scattered across a dozen traces.

That scattering is expected with OpenTelemetry tracing for the Claude API. A session's spans can be in several traces, for example when a later request is sent from a new root trace. With multiagent orchestration on, a session can also have several threads.

The attribute that ties everything together is `anthropic.session.id`. The developer groups spans by it, with the search running across traces instead of within one, and gets the whole session with all of its threads. Grouping by `gen_ai.conversation.id` would return one thread only, since it holds the session thread ID.